Git LFS files in plugins from an organization's Git marketplaces arrive only as placeholders on every computer, following a change in Claude Desktop v20.24353.0 (2027-01-05) for third-party (3P) deployments. If a plugin needs such a file, the organization should commit the file without Git LFS and then update any pinned commit.